Claude Code on the web (now called cloud sessions) can run multiple tasks in parallel across different repositories, all from a single interface, because Claude Code is running in the cloud. It creates pull requests (PRs) automatically and provides clear change summaries. Anthropic's October 20, 2025 announcement said that these two features help developers ship faster.